**I got a `spend_limit` object from the Claude API with `"amount": null`. So that member can spend without any cap?**

That conclusion does not follow. A `spend_limit` object is a cap on metered spend for one `scope` (what the limit applies to) and one `period` (the window it resets over). Its ID has the form `spl_...`, and its `amount` is an integer string in the minor unit of the organization's billing `currency`, such as `"50000"` for $500.00 in USD. A `null` amount says only that no numeric cap is configured at that particular scope. To learn whether a limit still applies to the member, check the effective report, `GET /spend_limits/effective`, which gives per-member effective limits.